Legacy ZDR (legacy zero data retention) is available on Claude in Microsoft Foundry under three conditions: the customer must be eligible, must request it, and must receive Anthropic's approval. The arrangement means that Anthropic does not store customer prompts or responses at rest after returning the API response, except where needed to comply with law or combat misuse. Anthropic is the data processor for Claude in Microsoft Foundry.